`BucketName`, `OrganizationId` and `UserProfileId` should stay fixed once an Enterprise Frontier Safeguards (EFS) storage stack is established, because altering any of the three cuts Anthropic off from that bucket. Updating the stack means running the `aws cloudformation deploy` command again with its `--parameter-overrides` part included. Any parameter omitted from the command retains its previous value, even when the template file contains a different one.